A new Claude Code session on the Anthropic API may start at the faster, more expensive speed without anyone running `/fast` in it. The cause is fast mode's default persistence: enabling it in an earlier interactive session carries forward on a supported model. With Fable 5.2, the carryover happens only when fast mode was enabled with Fable 5.2 in use. If you want every session to begin with fast mode reset, the option to configure is per-session opt-in.